**Q: What did an attempt cost when Claude Opus 5.5 had a Claude Fable 5.1 advisor on coding work, and what came back for the money?**

On Anthropic's internal agentic-coding benchmark, Claude Opus 5.5 at `high` effort with a Claude Fable 5.1 advisor cost $2.92 USD per attempt, about 2.1 times the cost of Opus 5.5 alone at that effort. The pairing scored 90.1%, a gain of 1.7 points that sits at the edge of run-to-run noise.

Opus 5.5 did use the help: it consulted about 1.4 times per attempt, and only 4% of attempts received no advice. Even so, the result lands about on Opus 5.5's own effort curve (its score against cost as effort rises), so the advisor bought roughly what more effort buys. The advisor tool is in beta.